A general counsel wants every salesperson who checks an NDA to see the same final instruction, word for word, so nothing skips her team.

The nda-review skill in the commercial-legal plugin of Anthropic's claude-for-legal repository handles this with `closing_action`. Claude is told to read it under `## NDA triage preferences` in `~/.claude/plugins/config/claude-for-legal/commercial-legal/CLAUDE.md` and, if it is configured, to append it verbatim at the end of every output. One of the skill's example configurations reads:

```
closing_action: "Forward this output and the NDA to your contracts
manager."
```

If the general counsel never configures `closing_action`, the output still ends with an instruction. In that case the skill has Claude append: "Route final NDA through your standard approval process."